**A new organization starts with its own settings**

Setting up Claude Models on Google Cloud (Anthropic managed) creates a new Anthropic organization for your Google Cloud project. That organization is separate from any other Anthropic organization your company has, including a Claude Enterprise organization. Several features are therefore granted or enabled for the new organization specifically.

*Restricted betas.* Certain beta features are open to selected organizations only. The organization created during setup needs its own access before it can use such a feature, even when a sibling organization at the same company was already admitted.

*HIPAA readiness.* This configuration doesn't transfer from another Anthropic organization. When it's enabled on Claude Models on Google Cloud (Anthropic managed), it covers the entire organization, and it's permanent: an administrator can't disable it. The feature eligibility table and the list of what HIPAA readiness does not cover are the two things to read beforehand.

*Customer-managed encryption keys (CMEK).* Using your own Google Cloud KMS key begins with a message to your Anthropic account representative, who turns CMEK on for the organization that setup created. You then open the Claude Console and follow the Google Cloud KMS setup, using its **Claude Platform** tab for the Console steps, to create, add, verify and attach the key.

*Signing in with Claude (beta).* This feature runs the other way. It isn't supported on Claude Models on Google Cloud (Anthropic managed), so an app that supports it has to be created in an organization on the first-party Claude API.

Three more features are unavailable to the new organization: MCP tunnels, linked billing (beta) and workload authorization grants (beta).